Creating a self-hosted runner pool for Claude Code leaves an entry in the Compliance API activity feed, which you read through `GET /v1/compliance/activities`. The entry gives the name chosen at creation in `display_name` and the identifier of the new pool, in the form "ccpool_01HX...", in `runner_pool_id`. In the feed, such entries have the type `claude_code_runner_pool_created`.